**Receiving MCP notifications that belong to no particular request**

Some notifications, such as word that a server's tool list changed, are unrelated to any request a Model Context Protocol (MCP) client has in flight. Receiving them takes a long-lived channel. Streamable HTTP previously used a GET endpoint for server-to-client messages. SEP-2575 ("Make MCP Stateless", Final, created 2025-06-18) swaps that endpoint for one call that behaves consistently on HTTP and STDIO: `subscriptions/listen`. The proposal is a historical record, so later changes are found in the current specification.